Once a product launch planner finishes drafting a checklist, the team wants it to work with their Linear workspace and stay off the open web, all in the same conversation.

One Python SDK call to Claude Managed Agents does this, provided the session is `idle`:

```python
client.beta.sessions.update(
    session.id,
    agent={
        "tools": [
            {
                "type": "agent_toolset_20260401",
                "default_config": {"permission_policy": {"type": "auto"}},
                "configs": [
                    {"name": "web_fetch", "enabled": False},
                    {"name": "web_search", "enabled": False},
                ],
            },
            {"type": "mcp_toolset", "mcp_server_name": "linear"},
        ],
        "mcp_servers": [{"type": "url", "name": "linear", "url": "https://mcp.linear.app/sse"}],
    },
)
```

`default_config` sets an `auto` permission policy, and the two `configs` entries disable `web_fetch` and `web_search`. The `mcp_toolset` entry points at the MCP server named `linear`, which is declared in `mcp_servers`. Both arrays are full replacements, so anything the session should keep must be listed. The change affects this session only, and `vault_ids` for MCP credentials can be attached only at session creation.